An observatory's software engineer has established that the old deployment linking Claude to the telescope-queue server must go before its replacement is built. One extra Docker Compose machine was added from that old deployment, and the engineer isn't sure what to do with it.

This is early removal in a Claude Enterprise MCP tunnel's certificate option change. It applies only when the second install needs a certificate authority (CA) not yet on the tunnel, another install uses the tunnel's second CA, and nothing but added hosts shares the first install's CA.

The added host is removed first. The first install follows, under its own name and directory, and an Owner revokes its CA if nothing else uses it. Next comes the second install's setup. Once it passes the setup page's tool call test, the host is added back with the second install as its first host.